**I administer our Slack workspace, so before I watch Anthropic's Claude Tag session I want to know whether it gets into what Claude has access to. And does it cover day-to-day team usage at all?**

Both topics are on the agenda of Anthropic's on-demand webinar "How Anthropic works with Claude Tag in Slack". To explain what Claude can and can't see, the session takes a deep dive into permissions and the agent-identity model. On daily usage, it goes through the channels and workflows that Anthropic's teams rely on every day across engineering, data science, and GTM. Claude Tag is the @Claude that those teams work with in Slack.